**I figured the Claude Code Analytics API was just a token counter for billing. Can it tell me whether developers keep the edits Claude Code proposes?**

It can, because tokens are only one of three kinds of data that the Claude Code Analytics API tracks:

- **Tool usage:** acceptance and rejection rates for the Claude Code tools Edit, MultiEdit, Write and NotebookEdit. These rates answer your question about kept edits.
- **Developer productivity:** sessions, lines of code added, lines of code removed, and the commits and pull requests created using Claude Code.
- **Cost:** token usage and estimated costs, broken down by Claude model. The cost figures are estimates.

All of these come from `/v1/organizations/usage_report/claude_code` as daily aggregates. Calling the endpoint requires Admin API credentials.